**Q: Where does Claude Code look for a plugin's hooks, MCP servers, and other JSON config if I don't tell it anything?**

Every component type has a default location under the plugin root, and Claude Code uses it when the manifest (the plugin's `plugin.json`) doesn't point elsewhere. For the configuration files, the defaults are:

| Component | Default location |
| :- | :- |
| Manifest (optional) | `.claude-plugin/plugin.json` |
| Hook configuration | `hooks/hooks.json` |
| MCP server definitions | `.mcp.json` |
| LSP server configurations | `.lsp.json` |
| Monitors array | `monitors/monitors.json` |

Only the manifest belongs inside `.claude-plugin/`; the other files are placed relative to the plugin root. If you leave the manifest out, Claude Code loads the components it finds in these standard locations.